**FAQ: adding a Cancel button to an agent that uses async tools**

On the Claude Messages API, a tool call becomes async when your application answers it with a `tool_result` block whose `status` is `"running"` and sends another `tool_result` for the same call later. Async tools need no beta header of their own.

*Will the API object if I drop a conversation while a call is running?*
No. The API never requires a call to end, so you can walk away when the user cancels or your process shuts down. The trouble comes if the conversation is sent again. The call's newest result still reads `running`, and Claude might wait for a result that never arrives. End the call unless you can still deliver its real outcome.

*What ends the call?*
A `failed` result. Its `content` opens with an identifier for the work, continues with any unsent output, and closes with a fixed sentence:

```json
{
  "type": "tool_result",
  "tool_use_id": "toolu_01",
  "content": "Job 31: 3 of 8 packages built. This tool call was stopped before it finished. Its outcome is unknown.",
  "status": "failed"
}
```

*Does that block halt the build?*
It doesn't. It only informs Claude that the call is over. Your own code has to stop the build.

*Should the Cancel handler send a request?*
Not when you've stopped work on the whole conversation. Add the block to `messages`, and it takes effect whenever that conversation is next sent. If the user cancels one job and the conversation continues, include the block in your next request. A last response that holds a server tool call or an MCP connector call with no result follows separate rules.